A backend developer logs in to her team's hosted issue tracker during a task in the morning. In the afternoon she opens a Code session in Claude Desktop on third-party (3P) and is surprised to find the tracker already logged in. It is still logged in the next day, after she has quit the app.

The cause is the **Keep cookies** setting in the menu of the built-in browser's **Browser** pane. In Claude Desktop 20.10192.0 or later, it is **Shared** by default for Code sessions. With **Shared**, Code sessions use the same saved sign-ins and cookies as tasks and keep them after the app quits. A sign-in made in a task applies in Code, and a sign-in made in Code applies in tasks.

A HIPAA-ready organization on the Enterprise Admin Console has **Until quit** as its default instead. She can also select **Per session** or **Until quit** herself.